**How do I kick off a grading loop on a Managed Agents session?**

I have a Claude Managed Agents session and want a second agent to check my agent's work. What do I send, in Python?

That feature is called Outcomes, and it is part of the Managed Agents beta. You start an Outcome by sending the session a `user.define_outcome` event, with the beta flag `managed-agents-2026-04-01`. The event carries a `description` for your agent (the writer), a `rubric` for the grader, and an iteration cap.

```python
import anthropic

client = anthropic.Anthropic()
BETAS = ["managed-agents-2026-04-01"]

client.beta.sessions.events.send(
    session.id,
    betas=BETAS,
    events=[
        {
            "type": "user.define_outcome",
            "description": TASK,
            "rubric": {"type": "text", "content": RUBRIC},
            "max_iterations": 5,
        },
    ],
)
```

Here `session` is the session you already created, and `TASK` and `RUBRIC` are strings. After each writer turn, a grader checks the artifact against the rubric.